A backend engineer, Aiko, has a containerized agent and expects that moving it to a serverless host means rewriting it. The Modal tier of the Claude Cookbook recipe "Hosting your agent" shows otherwise: the Python Claude Agent SDK agent stays the same, and `hosting/modal/modal_app.py` is short.

```python
app = modal.App.lookup("research-agent-hosting", create_if_missing=True)
image = modal.Image.from_dockerfile("hosting/Dockerfile", context_dir=".")
auth_token = secrets.token_urlsafe(32)
sandbox = modal.Sandbox.create(
    "serve",
    app=app,
    image=image,
    secrets=[
        modal.Secret.from_name("anthropic"),
        modal.Secret.from_dict({"AGENT_AUTH_TOKEN": auth_token}),
    ],
    volumes={"/data": sessions_volume},
    encrypted_ports=[8000],
)
print(sandbox.tunnels()[8000].url)
```

`"serve"` is appended to the image's ENTRYPOINT, like `command:` in Docker Compose. The `anthropic` secret, created beforehand, supplies `ANTHROPIC_API_KEY`. `sessions_volume` is a `modal.Volume` mounted at `/data` for sessions. The last line prints the HTTPS URL for port 8000. That URL is public and only the token gates it, so Aiko keeps from sharing both.